Someone who wants to ask plain-language questions about their glucose, meals and lab results in Claude, and to record entries from the same chat, can do so if that data is kept in Levels. The tool for this is the Levels connector, whose listing summarizes it as "Use your Levels glucose, meals and lab data in Claude, and log from the chat." Its page in the Claude marketplace is claude.com/marketplace/plugins/levels.